Priya, a machine learning engineer at a research firm, has been asked whether Claude's published web-research benchmark numbers can be checked independently or depend on internal tooling. They can be checked. A Claude Cookbook notebook published on June 25, 2026 shows that Claude's published agentic-search scores on DeepSearchQA and BrowseComp are reproducible on the public Messages API.

The notebook's harness, meaning the loop and settings wrapped around the model, combines three pieces: programmatic tool calling (Claude runs searches from code in a sandbox), server-side compaction (the API summarizes a long history), and task budgets (a total token allowance). The last two are enabled as betas.

Priya's team also keeps its own deep-research question set. She can point the same harness at that set, or at BrowseComp, by swapping the dataset, a few config lines, and the grader.